Renewal Watcher, Deal Debrief and Playbook Monitor are the three scheduled agents in the `commercial-legal` plugin of Anthropic's Claude for Legal. They run on a schedule and have no slash command. Renewal Watcher scans the contract register for cancel-by and renewal deadlines. Deal Debrief makes a weekly sweep of signed agreements that have playbook deviations and prompts the attorney to log context while memory is fresh. Playbook Monitor watches the deviation log and proposes playbook updates when a clause has drifted. As with all Claude for Legal output, what they produce is a draft for attorney review.